# How to hand work from Claude Opus 5.5 to a Sonnet or Haiku model

A common pipeline lets Claude Opus 5.5 plan a task and passes the same conversation to another Claude model for the remaining steps. Whether the second model sees the plan's thinking blocks, the reasoning Claude returned on earlier turns, depends on which model it is.

1. **List the candidates and what each reads.** Claude Sonnet 5.6 reads blocks from itself, Opus 5.5, Opus 5, Sonnet 5.5 and Haiku 5.5, but none from Opus 5.6 or Claude Fable and Claude Mythos models. Among Opus 5 and the Fable, Mythos, 5.5 and 5.6 models, Claude Sonnet 5.5 reads only itself and Haiku 5.5, and Claude Haiku 5.5 reads only itself.
2. **Pick by need.** Of those three, only Sonnet 5.6 can use Opus 5.5's reasoning.
3. **Rule out earlier models if the reasoning matters.** Claude Sonnet 5, Claude Haiku 4.5, Claude Opus 4.8 and earlier Opus, Sonnet and Haiku models read only each other's blocks. Claude Opus 5 reads that group and itself, so it can't read Opus 5.5 either.
4. **Plan the return trip.** Opus 5.5 reads itself, Opus 5, Sonnet 5.5 and Haiku 5.5, plus the earlier group, which every Claude model reads. It can't read Sonnet 5.6, Opus 5.6, Fable or Mythos blocks. Sonnet 5.6 therefore inherits the plan, but Opus 5.5 won't see Sonnet 5.6's reasoning afterward. With Sonnet 5.5 or Haiku 5.5 the situation is reversed.
5. **Send the whole conversation every time.** Change the model ID and leave the thinking in place. The API drops unreadable blocks for that request without an error or a charge, and Opus 5.5 reads its own blocks again on return.